**Briefing: what people do in Claude Code, and how to read your own numbers**

*Research findings.* The Claude Code ROI guide in the anthropics/claude-code-monitoring-guide repository cites Anthropic's research on software development impact. That research found that automation tasks made up 79% of Claude Code conversations, compared with 49% on Claude.ai. Directive conversations, meaning direct task completion, accounted for 43.8%. Feedback loop interactions, meaning iterative development and debugging, accounted for 35.8%.

*Languages.* In the same research, JavaScript/TypeScript led with 31% of queries. HTML/CSS followed at 28%, and Python stood at 14%.

*A local measure of engagement.* To see patterns inside one organization, the guide proposes analyzing how long developers stay in Claude Code sessions. Its scheme labels sessions over 30 minutes as deep work, sessions of 5-30 minutes as feature development, and sessions under 5 minutes as quick questions or fixes.

*Limits.* The guide cautions that its own metrics and examples were generated from limited sample data and hypothetical scenarios. It names four ways in which development workflows differ:

- Team practices: some teams prefer frequent small commits, while others batch larger changes.
- Project types: frontend patterns are not the same as backend API work.
- Developer experience: senior and junior developers may ask Claude for different kinds of help.
- Organizational culture: code review practices, testing requirements and deployment processes all influence usage.

*Who decides what counts.* According to the guide, an organization should settle for itself what productivity means. Claude Code provides the measurement tools, but the team's goals and workflows determine how the results are interpreted.